One question in the eval for a Claude-based spreadsheet-formula helper has failed in every round. The developer has added three paragraphs to the prompt aimed at that single case, and it still comes back marked wrong.

The next place to look is the grader, the component that marks each answer as right or wrong. When an eval case for a Claude app fails every round, suspect the grader before grinding more prompt content at it. She should read the answer alongside the grader's verdict and check whether the marking holds up.

Grader faults can distort apparent wins as well as failures. In one measured case, re-grading shrank a claimed +9-point win to +3. Auditing the grader therefore comes before believing a persistent failure, and before any further prompt edits are aimed at it.